**Surely every 503 is worth at least a couple more attempts? My Compliance API file delete says Anthropic doesn't know where our data is stored.**

Not this one. The message "Anthropic cannot establish where an organization's data is stored, so nothing was deleted." comes with the error code `organization_data_location_unknown` in `error.details.error_code`, and its `x-should-retry` header is always `false`. Sending the request again returns the identical response.

Both deletes for the new projects experience can return it: `DELETE /v1/compliance/apps/projects/{project_id}` and `DELETE /v1/compliance/apps/chats/files/{claude_file_id}`. Exclude this code from any generic 5xx retry logic. To move forward, check whether an earlier call already deleted the project, and if the content still needs deleting, send the `request-id` header to your Anthropic representative.